Looking up a PagerDuty endpoint and setting up the request are handled by two different files in the PagerDuty plugin of Anthropic's claude-tag-plugins repository. Auth headers, request setup, the REST-vs-Events-v2 split and the `pagerduty()` curl helper belong to SKILL.md. The endpoints themselves, for incidents, alerts, log entries, services and integrations, escalation policies, schedules and overrides, on-calls, users and contact methods, teams, priorities, tags, maintenance windows, business services and the status dashboard, analytics and Events API v2, are listed in the pagerduty-api skill's `references/api.md`, which also links PagerDuty's official docs at `https://developer.pagerduty.com/api-reference/`.